# Postmortem: a skill version vanished under a `Delete*` deny on Claude Platform on AWS

**Summary.** A cleanup script removed a skill version that the team meant to keep. Its role carried an IAM deny on `aws-external-anthropic:Delete*`, which the team had assumed blocked every removal.

**Background.** Claude Platform on AWS controls access with AWS IAM. Every API route maps to an action under the `aws-external-anthropic` prefix, and a deny matches the action name that a route maps to. The Skills actions are `CreateSkill` (`POST /v1/skills`), `GetSkill`, `ListSkills` (`GET /v1/skills`), `UpdateSkill` and `DeleteSkill` (`DELETE /v1/skills/{id}`).

**Cause.** The script called `DELETE /v1/skills/{id}/versions/{version}`. That route maps to `UpdateSkill`, which `Delete*` does not match. The same holds for creation: `POST /v1/skills/{id}/versions` also maps to `UpdateSkill`, so a deny on `aws-external-anthropic:Create*` leaves version creation open.

**Related findings.**

1. The role could archive agents. Agents support archiving only, with no hard delete, and `ArchiveAgent` is untouched by a `Delete*` deny.
2. The role could download skill bytes through `GetSkill`. This action spans `GET /v1/skills/{id}`, `/versions`, `/versions/{version}` and `/versions/{version}/content`, so any read-only principal can do more than list skills. The team accepted this.

**Remediation.** The team added denies on explicit action names. The first three close every write route under `/v1/skills`, and the last three close every write route under `/v1/agents`:

```text
aws-external-anthropic:CreateSkill
aws-external-anthropic:UpdateSkill
aws-external-anthropic:DeleteSkill
aws-external-anthropic:CreateAgent
aws-external-anthropic:UpdateAgent
aws-external-anthropic:ArchiveAgent
```